**`--ignore-not-found` and the `tunnel-setup` refresh**

`kubectl delete secret tunnel-setup --ignore-not-found` opens the Helm commands that store a new setup token for a Claude Enterprise MCP tunnel. The block after it prompts for the token and creates the Secret, and `kubectl` prints `secret/tunnel-setup created`. If the old Secret holds the wrong credential, record which one before deleting it.

```bash
kubectl -n mcp-tunnel delete secret tunnel-setup --ignore-not-found
(
  printf 'Setup token: '; read -rs TOKEN; echo
  [ -n "$TOKEN" ] && printf %s "$TOKEN" |
    kubectl -n mcp-tunnel create secret generic tunnel-setup \
      --from-file=setup-token=/dev/stdin
)
```

Installs with another name use it in place of `mcp-tunnel`. Research preview tunnels need release 3.0.0 or later.